**Claude Code's retry without tool search**

The retry without tool search, in Claude Code v2.1.305 or later, resends a request stripped of its `defer_loading` fields and `tool_reference` blocks. It follows a `400` or `422` from an LLM gateway that names tool search or whose cause Claude Code doesn't recognize. Once the retry succeeds, later requests in that conversation omit those parts as well. Developers keep working with their MCP tools loaded upfront, and the gateway needs no change. When Claude Code tries tool search again, the gateway can see another rejected request and its retry.